The span was started, but the Claude call still landed outside it. In a farm-equipment maintenance app, a Go function that condenses open repair issues discarded the context returned when the span began and handed the older context to the Anthropic Go SDK.

With OpenTelemetry tracing, an SDK call nests under an application's span in three moves. Start the span and keep the `ctx` that `Start` returns, defer `span.End()`, and pass that returned `ctx` to the SDK call:

```go
ctx, span := otel.Tracer("my-service").Start(ctx, "summarize_issues")
defer span.End()
message, err := client.Messages.New(ctx, params)
```

`"my-service"` names the tracer and `"summarize_issues"` names the span. The application's span then contains the SDK span, which contains the Claude API span. For that innermost level to join, the app must also have called `otel.SetTextMapPropagator(propagation.TraceContext{})`, since OpenTelemetry for Go registers no propagator by default.